**What Claude knows about a Skill at startup**

Only two pieces of each Agent Skill enter Claude's system prompt at startup: the name and the description, both taken from the YAML frontmatter of the Skill's `SKILL.md`. Everything else waits on disk. When the instructions or a supporting file are needed, Claude fetches them using bash Read tools. On-demand reading is possible because Skills run where a filesystem, bash commands and code execution capabilities are all present, namely a code execution environment.